`body=` and `isinstance(` each mark a low-level pattern to review in an `anthropic` Python SDK 0.x to 1.x upgrade. A `body=` argument matters on `client.get`, `client.post`, `client.put`, `client.patch` or `client.delete` when its value is `bytes`, whether a `b"..."` literal, the output of `.encode()` or a bytes variable. An `isinstance(` call matters when it checks against `Stream` or `AsyncStream` and is aimed at message streams.